The `ca.pem` mount, which lets self-hosted Claude Managed Agents on Docker Compose trust your own certificate authority, comes with two extra rules. If the `cma-server` service has its own `volumes:` list, add the mount to `/etc/cma-server/ca.pem` there too. And at each upgrade, copy `ca.pem` and repeat the `docker-compose.yml` edits before you start the new stack.